Hosts added later to a Claude Enterprise MCP tunnel on Docker Compose use the server certificate of the host set up first. If that first host is removed while such hosts stay, one of them must take over. It receives the contents of `data/`, minus `connect-token`, with owner and mode unchanged, followed by the daily renewal, and finally both of its containers are created again. Transfer copies get deleted and the `data/` backup is kept. This is the CA move, skipped in every other removal.